When the question is how many tokens an organization consumed and what they cost, the API to choose is the Usage and Cost Analytics API. It fits that need better than the product analytics APIs (the Claude Code Analytics API and the Claude Enterprise Analytics API), which center on productivity, engagement, and adoption. The choice holds whichever product the organization manages, because both Claude Console and Claude Enterprise organizations are served by it.